**Changing a saved workflow and running it in the same session**

There are two ways to alter a dynamic workflow you saved in Claude Code: modify its `.js` file by hand, or have Claude do it. An edited version becomes runnable mid-session once `/reload-skills` has re-read the workflow directories, after which you invoke `/<name>` once more. One step belongs ahead of either kind of edit, which is loading Claude's script-writing reference. The bundled skill for that is `/workflow-authoring`, and it requires Claude Code v2.1.248 or later.